Code execution containers come with data retention of up to 30 days. One Claude API feature built on those containers lets Claude write Python that invokes a developer's tools without returning to the model between calls. This feature, programmatic tool calling, is therefore outside zero data retention (ZDR) eligibility.